**Reproducing Stage 2 of the guided demo in the warmup**

To get the guided demo's Stage 2 behavior from the `00-warmup` breakout in Anthropic's agent-sdk-workshop repository, take memory away from the agent. The warmup begins with tools, subagents and memory all on, which resembles Stage 3. Stepping back one stage takes a single edit followed by a re-run with `./workshop breakout 00-warmup`: remove `"memory"` from `TOOL_CATEGORIES`, the list that holds the agent's tool categories.